# Questions about observing a Managed Agents session on Amazon Bedrock

These answers concern the Stream Events endpoint in the beta Claude API for Managed Agents on Amazon Bedrock.

**Can a client see an event before it is complete?**
Yes, for two event types. Setting the optional `event_deltas[]` query parameter makes the connection also receive `event_start` and `event_delta` while an event is being produced, ahead of the event itself. The parameter takes `agent.message` or `agent.thinking` and may be repeated to request both. These deltas are best-effort.

**If only `agent.message` is requested, do thinking previews arrive too?**
No. The server sends previews of the requested event types and no others.

**How does a client learn that the session's context was summarized?**
The stream emits `agent.thread_context_compacted`, which indicates that context compaction (summarization) took place during the session. Its fields are `type`, `id` and `processed_at`.

**Where does the creation of a child thread show up?**
It is written to the parent thread's output stream as `BetaManagedAgentsSessionThreadCreatedEvent`, which lets clients observing the session see the new child.

**Why are there two events for agent-to-agent messages?**
Each one serves a different side. `BetaManagedAgentsAgentThreadMessageSentEvent` is an observability event emitted to the sender's output stream when the message is sent. `BetaManagedAgentsAgentThreadMessageReceivedEvent` is a delivery event written to the target thread's input stream when the message arrives.